**Picking up a turn instead of starting it over**

To carry on an unfinished Claude turn, an application can send a later request with a resumption token and the turn's blocks. The token arrives only at the end of a response, so a turn's first request cannot be resumed if its connection drops. When the API cannot resume a turn, it returns an error rather than starting the turn over. The feature behind this behavior is Resumable Messages, a beta (header `resumption-2026-10-08`) that developers choose whether to enable on models such as `claude-fable-5-2`, `claude-mythos-5-2` and `claude-sonnet-5`.